An engineering manager at a payments company watches his developers spend long sessions going back and forth with their coding assistant, and he wants to know whether a newer model would finish the same jobs in fewer exchanges. Each exchange is a turn, and his team often runs several AI agents together on one task.

A customer quoted on Anthropic's Claude for financial services page reported on this pattern of work: "Claude Fable 5 delivers more capable engineering in fewer turns than prior models—handling the complex multi-agent workflows our employees run daily in Claude Code." The comparison is with prior models, and the setting is daily multi-agent work in Claude Code. The manager can treat it as one customer's experience with Claude Fable 5; the quote gives no figure for how many turns were saved.